**I've been poking around Claude for Legal, and it looks like my playbooks and house style are kept apart from the general company information. Have I got that right?**

Yes. Anthropic's Claude for Legal plugins separate the two kinds of information. The shared Company Profile "holds the facts that are true regardless of which plugin you're using," such as the organization's name, its jurisdictions and its overall risk appetite. Material that belongs to one plugin goes in a per-plugin practice profile, which covers playbooks, review frameworks, house style and matter workspaces. Those practice profiles live alongside the Company Profile, in each plugin's own folder.